**Dialogue: tool settings for a general-purpose agent on Claude Managed Agents (Python SDK)**

**Ines:** My agent takes whatever task users send. Shouldn't it have web access, in case?

**Tomas:** An open-ended job is the case where the web tools stay off. You enable `web_fetch` or `web_search` only when the job, as described, needs the web. Tell the user how to switch them on. This entry goes in the `tools` list of `client.beta.agents.create`:

```python
{
    "type": "agent_toolset_20260401",
    "default_config": {"enabled": True, "permission_policy": {"type": "auto"}},
    "configs": [
        {"name": "web_fetch", "enabled": False},
        {"name": "web_search", "enabled": False},
    ],
}
```

**Ines:** Why two config keys?

**Tomas:** `default_config` carries the settings for the whole toolset. `configs` names individual tools, so those two go off and the others remain on.

**Ines:** And with `auto` I have nothing to handle?

**Tomas:** You do. A tool call can pause for your approval under `auto`, and the loop that streams the session's events has to reply to it.

**Ines:** I could reply `allow` each time and move on.

**Tomas:** Never approve every paused call. If a run has nobody watching it, reply `deny`.

**Ines:** Suppose one run needs different tools, or another system prompt.

**Tomas:** `model`, `system` and `tools` are set on the agent object, but a session can override them. Pass the `agent_with_overrides` form of `agent` to `client.beta.sessions.create`, and the change holds for that one session only.